A neighborhood association volunteer has a web link to the town council's meeting packet. When he asks Claude to read it, Claude's WebFetch is blocked from retrieving the file.

PDF Tools, a plugin in the Claude marketplace that targets Claude Desktop and other local MCP hosts, offers another route. It can fetch PDFs from HTTP(S) URLs, that is, ordinary web addresses, to the user's local machine, and its listing says this includes cases where Claude's WebFetch is blocked. The packet ends up as a file on the volunteer's computer. A downloaded PDF can be opened immediately in the plugin's viewer for filling, signing, page management, extraction or analysis. He can go straight from the link to searching the packet or pulling out the pages that concern his street.